**What an application does so Claude can follow a discussion**

For Claude to answer a later question in light of earlier ones, the earlier messages have to be present in the request it receives. An application achieves this by keeping its own running list of every message and by attaching that whole list, not just the newest message, to each call. Together, those two steps are how conversation context is maintained with the Anthropic API, which holds no history of its own.